Code that starts Claude's answer with `<report>` in order to lock in an XML layout depends on the model it calls. With Claude Mythos Preview, Claude 4.6 or any later model, that developer-written opening is unsupported. Such code needs system prompt instructions instead, or structured outputs where the model supports that feature. The unsupported technique, supplying the beginning of the `Assistant` turn, is named prefilling.